**Q: I wrote an MCP server in Python. Do I have to build a whole client app just to see whether it works?**

No. The Python SDK for MCP (the Model Context Protocol) ships with a browser-based testing tool called the MCP Inspector. It lets you debug and test your server in real time, with no full application attached. You launch it from your terminal with the `mcp dev` command, open the local address it gives you, and exercise the server's tools directly in the browser:

```bash
mcp dev mcp_server.py
```

The inspector is built into the Python MCP SDK, so it is the natural first stop while the server is still taking shape. The version that `mcp dev` starts today is version 2, which needs Node.js 22.19 or later.